**Troubleshooting: a Claude Desktop 3P user sees the wrong models or connection**

*Applies to:* organizations that manage Claude Desktop 3P in the Enterprise Admin Console, for users who belong to several groups with permission policies. A permission policy holds the settings that differ for one group, and policies rank in the order listed under **Organization settings > People > Permission policies**.

**Symptom: the user isn't on their team's own connection.** Look for a higher-ranked policy that sets any connection setting. The user's connection comes from the highest-ranked policy that sets **Inference provider** or another connection setting, such as a request header. A first policy that adds just one header therefore wins over a second policy with its own connection. The user gets the organization-wide connection with that header, and none of the second policy's connection or model settings. Dragging the team's policy above the header policy changes which one decides.

**Symptom: a model setting from a higher-ranked policy is ignored.** Find out where the connection comes from. When it comes from a policy with its own connection, that policy supplies all model settings, the model list included. Only in other cases does each model setting come from the highest-ranked policy that sets it, with the organization-wide settings as the fallback.

**Symptom: a model that one policy turns off is still available.** The model list and **Disabled models** count as one setting when policies combine. A higher-ranked policy that sets either of them can let the user have a model that a lower-ranked policy leaves out or turns off. The organization-wide **Disabled models** list applies in every case, so it is the place for a model that nobody should use. For a policy with its own connection, check that an entry of that list matches the model ID, or the group can still use the model.